**Before I migrate: I want the agent to behave exactly like it did under `coordinator`, using only my listed agents. I assume new features stay off unless I opt in?**

It's the reverse. When a Claude Managed Agents (beta) agent moves to `multiagent_20261001`, omitting `workflows` and `subagents.inline_agents` leaves both enabled, so it can start workflow runs and define its own subagents. Disable them in the migrating update:

```json
{
  "multiagent": {
    "type": "multiagent_20261001",
    "subagents": {
      "type": "enabled",
      "predefined_agents": [
        { "type": "agent", "id": "agent_01J8XkN5uT3vHpLqRfWdY2" }
      ],
      "inline_agents": { "type": "disabled" }
    },
    "workflows": { "type": "disabled" }
  }
}
```

Include `advisor` too if the agent has one, or it will be disabled. Amazon Bedrock doesn't accept this type.